You run a Claude Enterprise MCP tunnel with Docker Compose, and one warning repeats in the proxy's log each time a request passes through. Is something wrong? Not if the connection came from your `tunnel-client` container. Docker Compose installs log `connection from a non-loopback address` per request, and the line carries a `peer_addr` field. As long as that field holds the `tunnel-client` container's address, treat the warning as expected.